A junior sales rep who books meetings all day wonders whether learning to build tools with AI could change her job, or whether that work always belongs to developers. At OpusClip, Anthropic's case study reports, the go-to-market (GTM) team's tools weren't handed down from engineering; the team built them with Claude Code. Franz-Josef Schrepf, Head of Enterprise Revenue and Partnerships, said: "I've never written production code. But after a few weeks with Claude Code, I was building workflows that my team uses daily." Blake Umlauf moved from BDR (business development rep) to GTM Engineer. Revenue Operations manager Patrick Donnelly automated manual renewal prep and shifted his focus to customer health scoring and pipeline automation.